**Screen reader mode: version requirement and ways to enable it**

Claude Code's screen reader mode, which gives the CLI plain, sequential text output, requires version 2.1.181 or later. There are three ways to enable it:

- A command-line flag, `claude --ax-screen-reader`, for one session.
- An environment variable, `CLAUDE_AX_SCREEN_READER=1`, for every session in a terminal.
- A settings file entry, `"axScreenReader": true` in `~/.claude/settings.json`, to keep it on permanently.